An administrator who has read that CMEK and zero data retention (ZDR) conflict should check which product the statement covers. The conflict is specific: on Claude Platform, one workspace can't have both a customer-managed encryption key (CMEK) and legacy zero data retention (Legacy ZDR). An organization may run CMEK together with Claude Code ZDR when the product is Claude Enterprise.